Before building a Claude API application, ask whether you can write down every step needed to finish the job. If you know those steps exactly, define them in order as a structured workflow. If the steps are unclear and you cannot say in advance what they should be, hand Claude the objective along with tools and let it decide how to proceed. That second pattern is called an agent.